"Claude IT Setup for Nonprofits", Anthropic's on-demand webinar, teaches the person administering Claude how to test and verify the setup before the rest of the team is invited. It supplies a checklist that names every step along with its path in the admin console. Anthropic states the aim as moving an organization from "provisioned" to "configured and in use".